**Q: We're adding elicitation to our MCP client. Does the protocol dictate what the prompt looks like, or can we design it ourselves?**

The design is yours. The Model Context Protocol (MCP) does not mandate a specific user interaction model for elicitation, the feature through which servers ask users for information. The 2026-07-28 specification does set requirements that any interface MUST meet:

- Make clear which server is requesting the information.
- Respect user privacy and provide clear decline and cancel options.
- In form mode (structured data collected through the client), let users review and modify their responses before sending.
- In URL mode (the user goes to an external URL), clearly display the target domain or host and gather the user's consent before navigating there.